"Detailed Review" is the second collapsible block in the review template of the `review-pr-ci` command in anthropics/claude-cookbooks. It holds four subsections:

```markdown
### Code Quality
[Analysis of code patterns, readability, maintainability]

### Security
[Any security considerations or concerns]

### Suggestions
[Optional improvements that aren't blocking]

### Positive Notes
[What was done well - be specific]
```

The bracketed lines are placeholders describing what Claude should write under each heading when it reviews a pull request.